It is late in an on-call shift, and Deshawn has a skill ID copied from a log line. He wants to see what it refers to straight from his terminal, without opening a project or writing a script.

One curl command against the Claude API does it. The Get Skill endpoint answers `GET /v1/skills/{skill_id}` with the Skill object for that ID. Deshawn puts the ID in `SKILL_ID`, has his API key in `ANTHROPIC_API_KEY`, and runs:

```bash
curl https://api.anthropic.com/v1/skills/$SKILL_ID \
    -H 'anthropic-version: 2026-10-21' \
    -H "Authorization: Bearer $ANTHROPIC_API_KEY"
```

The key travels as a Bearer token in the `Authorization` header, and the version header is set to `2026-10-21`. This form targets `api.anthropic.com`; Claude Platform on AWS, Google Cloud (Anthropic managed) and Microsoft Foundry use other hosts and credentials.